A misspelled key in a settings template cost Rafael an afternoon, because Claude Desktop simply ignored it. He edits the templates that his company's bootstrap server, an HTTPS endpoint returning each user's configuration, sends to the app, and he wants mistakes caught as he types. The published bootstrap JSON Schemas provide autocomplete and validation when a template references one. In a JSON template, Rafael adds a `"$schema"` key that points at the schema. In a YAML template, he adds a comment line and replaces the ellipsis with the schema's location:

```yaml
# yaml-language-server: $schema=…
```

He chooses the schema that matches his format: `bootstrap-config-v2.schema.json` for the recommended nested format, or `bootstrap-config-v1.schema.json` for the flat one. Both are under `/third-party/claude-desktop/schemas/`.